**Can I send Claude a picture through the Messages API, or does it only take text?**

*I'm new to the Claude API. My app lets people upload photos of houseplants, and I'd like Claude to comment on them.*

Yes, Claude reads images as well as text in a Messages API request. Give the `user` message a `content` array instead of a plain string. Each item in that array is a content block, and a picture is a block with `"type": "image"` plus a `source` object that says where the image comes from. A Python message with one picture and one question looks like this:

```python
message = {
    "role": "user",
    "content": [
        {
            "type": "image",
            "source": {
                "type": "url",
                "url": "https://platform.claude.com/docs/images/vision-example.jpg",
            },
        },
        {"type": "text", "text": "What is in the above image?"},
    ],
}
```

Put that dictionary in the request's `messages` list.